A project lead at a pharmaceutical company is reviewing early research for a new medicine and needs a list of what must be covered. Anthropic's clinical-trial-protocol skill, in the healthcare plugin, sets quality checks for drugs and biologics in its research step. Classification covers over-the-counter or prescription status, controlled schedule and whether it is a new chemical entity (NCE). The pathway must be named as NDA, ANDA, 505(b)(2) or BLA, with CFR references documented, the reference drug identified and the pathway's clinical data requirements stated. IND requirements and clinical hold risks must be addressed. So must ICH guidelines E6 (GCP), E9 (statistics) and E10 (control group), the needs of pediatric and geriatric populations, and, for biologics, manufacturing and CMC considerations.